**How little can I tell Anthropic about an end customer and still use a Claude API user profile for them?**

You can create and use a user profile, the record that lets Anthropic attribute requests to one end customer, without providing any identifying information. The `name` field is optional. When a name can't be shared, leave `name` out and send `external_user_details.name_hash` in its place.

Email addresses travel only in hashed form: a user profile has no field for the address itself, so the value to send is `external_user_details.email_hash`. You compute both hashes yourself.

The only field that is ever required is `access_type`, which must be `passthrough` for a company that buys API access from you.